# How to drive the browser toolset from your own Python loop

The browser toolset class, in beta in Anthropic's Python and TypeScript SDKs, lets Claude operate a web browser through a driver that you supply. The SDK's tool runner can run the agentic loop, but it is optional. This how-to replaces it with a Python loop over `client.beta.messages.create`, using `claude-opus-5-6`.

Four names come from your application. `client` is your Anthropic SDK client, `MyBrowser` is your subclass of `BetaAbstractBrowserToolset20260801`, `backend` wraps a browser automation library, and `url_policy` is your check on `navigate` URLs.

1. Open the toolset in a `with` block, which manages its lifetime.
2. Put the instance itself in `tools`.
3. Append `response.content` as an assistant message.
4. Keep the `tool_use` blocks whose `toolset_name` matches the toolset, and leave the loop if there are none.
5. Answer calls in order with `browser.tool_result(call)`. After one fails, answer the rest without running them.
6. Send all results as one user message.

```python
from anthropic.types.beta import BetaMessageParam, BetaToolResultBlockParam

NOT_EXECUTED = "Not executed: an earlier action in this turn failed."
MAX_TURNS = 10

with MyBrowser(backend, url_policy=url_policy) as browser:
    messages: list[BetaMessageParam] = [{"role": "user", "content": "Open example.com"}]
    for _ in range(MAX_TURNS):
        response = client.beta.messages.create(
            model="claude-opus-5-6",
            max_tokens=1024,
            tools=[browser],
            messages=messages,
        )
        messages.append({"role": "assistant", "content": response.content})
        calls = [
            block
            for block in response.content
            if block.type == "tool_use" and block.toolset_name == browser.toolset_name
        ]
        if not calls:
            break
        results: list[BetaToolResultBlockParam] = []
        failed = False
        for call in calls:
            if failed:
                results.append(
                    {
                        "type": "tool_result",
                        "tool_use_id": call.id,
                        "toolset_name": call.toolset_name,
                        "content": NOT_EXECUTED,
                        "is_error": True,
                    }
                )
                continue
            result = browser.tool_result(call)
            failed = bool(result.get("is_error"))
            results.append(result)
        messages.append({"role": "user", "content": results})
```

The two imports from `anthropic.types.beta` annotate the lists: `BetaMessageParam` types the conversation and `BetaToolResultBlockParam` types one turn's answers. `MAX_TURNS = 10` caps this example at ten requests.